UIStateManager and ComponentManager are two backend managers in the UI State and Components System of the email-agent demo (anthropics/claude-agent-sdk-demos). UIStateManager has three responsibilities: template discovery, hot reload and database operations. ComponentManager has one, which is managing component instances. Both sit behind the WebSocketHandler, the backend piece that broadcasts state updates and components to the React frontend.